`user_id` is the only path parameter of the Claude API's Get User endpoint, `GET /v1/organizations/users/{user_id}`. Its type is string, and it holds the ID of the User, meaning the organization member whose record the request retrieves. In a curl call, the value can come from a shell variable placed at the end of the URL:

```bash
curl https://api.anthropic.com/v1/organizations/users/$USER_ID \
    -H 'anthropic-version: 2026-10-21' \
    -H "Authorization: Bearer $ANTHROPIC_API_KEY"
```